**Q: I assumed the system prompt my MCP server sends with a sampling request always reaches the model word for word. Would I at least be notified if it didn't?**

There is no such guarantee. In Model Context Protocol (MCP) Sampling, where a server asks the client for a language model completion, `systemPrompt` is an optional field through which the server requests a specific system prompt. The client MAY modify that prompt or ignore it altogether, and it can do either without communicating the change to the server. Write your server so that it does not depend on the prompt having been applied as sent.

As of protocol version `2026-07-28` Sampling is deprecated, and existing implementations SHOULD migrate to integrating directly with LLM provider APIs.